A developer is building a live activity feed for an incident-response agent connected to several outside services. The feed must show which service each tool call went to, and labels such as "server1" would mean nothing to the on-call staff.

In Claude Managed Agents (beta), the `name` given to a Model Context Protocol (MCP) server in `mcp_servers` does two jobs. It is the value that `mcp_server_name` must match in the server's `mcp_toolset` entry in `tools`, and it is surfaced on MCP tool events in the session event stream. A descriptive name therefore works as the label. These are arguments to `client.beta.agents.create` in the Python SDK:

```python
mcp_servers=[
    {"type": "url", "name": "github", "url": "https://api.githubcopilot.com/mcp/"},
],
tools=[
    {"type": "mcp_toolset", "mcp_server_name": "github"},
],
```

The name must be unique within the agent and 1–255 characters long.